**Switching from a preset to a custom connection in Claude Tag**

An admin setting up a connection for Claude Tag may open one of the preset connection forms and then decide that a custom connection is needed. Starting over is unnecessary. The Claude Code 2.1.267 release notes of September 9, 2026 reported a new link on those preset forms in the Claude Tag admin settings that makes the switch in place, labeled "Use a custom connector".